**Q: I sent `null` to reset a channel's Claude Tag reply mode and got a 400. How do I undo it?**

A stored `reply_mode` can't be cleared. In the Claude Tag API (beta, Claude Enterprise organizations only), this setting controls how Claude takes part in a Slack channel, and sending `null` to a channel that stores a mode returns `400`.

To restore Claude's default behavior, store the `automatic` mode as the value of `reply_mode`:

```json
{"type": "automatic"}
```

The claude.ai name for this mode is **Respond automatically**. Claude reads the channel and replies when it can help, though it can stop reading a quiet or busy channel on its own.